Which field names come back from a Claude API telemetry destination request depends on one header. An Anthropic SDK or CLI release from the beta period keeps working and receives the old names, such as `delivery_health.last_error`. An upgraded release receives only new names, such as `delivery_health.traces.last_error`, even through the methods that remain under `beta`, so those calls should be moved out of `beta`. The header that the upgraded methods no longer send is `anthropic-beta: telemetry-destinations-2026-08-11`.